**"Restart deadline for configuration changes" setting**

"Restart deadline for configuration changes" was added to Claude for Government in release 2026.08.28.1, under Config > Compliance and telemetry. It sets how long members can keep working after a settings change before Claude Desktop requires the restart that applies the change. The setting takes effect on Claude Desktop 1.40609.0 or later.